**My `tools` array is one generic dispatcher that never changes, and the real tool names live in the system prompt. That sidesteps the tool-change issue with preserved thinking, doesn't it?**

It only moves the issue. On Claude API models with preserved thinking, such as Claude Fable 5.2 and Opus 5.5+, a thinking block's `signature` covers the top-level `system` prompt as well as the tools. When the callable tools are named in that prompt, adding or removing one means editing the prompt, and replayed thinking blocks stop matching.

Freeze the system prompt for the life of the conversation. Whenever availability changes, append a message that announces it, for example "You can now call X". Nothing previously sent is altered, so earlier reasoning stays valid.